`NODE_EXTRA_CA_CERTS` points Claude Code at a bundle of certificate authority (CA) certificates. Use it when an SSL certificate error tells you to set it and you are behind a TLS-inspecting proxy or a private CA. Export your organization's CA bundle, then give its path:

```text
NODE_EXTRA_CA_CERTS=/path/to/ca-bundle.pem
```

Do not set `NODE_TLS_REJECT_UNAUTHORIZED=0` as a workaround, since that turns off certificate validation entirely.